# Planning and Core Maintainer review in MCP

"Planning begins" and "Core Maintainer review opens" are the first two milestones of the Model Context Protocol (MCP) release cycle. Planning begins 8 months before a specification release, when Core Maintainers propose a roadmap and gather feedback from maintainers and working groups. Core Maintainer review opens 6 months before release. At that milestone, priorities are published and scheduled reviews of SEPs, the proposals for changing the MCP specification, begin.